**Authentication results 0 and 1 in the Zoom Windows SDK**

A result of 0 from Zoom Windows SDK authentication is the signal to go on and join the meeting, while a result of 1 says the SDK Key/Secret is empty and calls for checking the JWT (JSON Web Token). The Windows authentication guide of the Zoom plugin, in Anthropic's knowledge-work-plugins repository, maps these `AuthResult` numbers to enum names: 0 corresponds to `AUTHRET_SUCCESS`, and 1 corresponds to `AUTHRET_KEYORSECRETEMPTY`.